**Troubleshooting budgets and spend limits on Claude Platform**

A task budget is a token allowance that the model sees and paces itself against. It is a beta Claude API feature that requires streaming and is offered on only some current models.

**A request with a task budget is rejected.** One cause is a value below the documented floor, which is not accepted. Raise the budget, and confirm that the model supports the feature.

**Outputs look like refusals after a budget was added.** Very tight task budgets can produce refusal-like behavior. Resize from data: measure per-task token spend with no budget, begin at the 99th percentile, and test up or down from there.

**Pass rate keeps sliding as the budget shrinks.** This matches Anthropic's coding measurements, in which a few points of pass rate were exchanged for a much larger proportional drop in cost per task, with the penalty increasing at tighter values. Return to the last value that met your quality bar.

**Cost per task did not fall after setting a session budget or spend limit.** Those controls cap damage and do not make tasks cheaper. A Managed Agents session budget is a hard dollar stop, entered in cents ("500" is $5). A workspace spend limit is the final backstop for the whole workspace. The control that saves per-task money is the task budget.

**Managed Agents usage was not caught by the workspace spend limit.** Check whether the sessions ran in the Default Workspace, where that limit can miss some usage, including Managed Agents sessions. Use the organization's spend limit, which covers it.